A city newspaper's research desk says the attachment count on an internal page is too low for its biggest claude.ai project. The developer's script, written for the paper's Claude Enterprise organization, makes one call and counts what comes back:

```bash
curl --fail-with-body -sS -G \
  "https://api.anthropic.com/v1/compliance/apps/projects/{project_id}/attachments" \
  -H "x-api-key: $ANTHROPIC_COMPLIANCE_ACCESS_KEY" \
  -H "anthropic-version: 2026-10-21"
```

This is List project attachments in the Claude Compliance API, and one call returns one page. The response carries `has_more` and an opaque `next_page` token. While `has_more` is `true`, the script should repeat the request with that token as the `page` query parameter. A final page ends this way:

```json
{ "has_more": false, "next_page": null }
```

A short or empty `data` array isn't a stop signal, since a page can hold fewer entries than `limit`, or none, while `has_more` is still `true`.